**Q: I keep my files on Pinata and saw there's a Pinata plugin for Claude. Is that an Anthropic product, and what does it actually let me do?**

Pinata makes the plugin, not Anthropic. Its listing in the Claude marketplace on claude.com, at claude.com/marketplace/plugins/pinata, credits it as "Made by Pinata" and also carries the label "Anthropic verified". So the author is Pinata, and the verified mark appears alongside that credit.

As for what it does, the listing describes it this way: "Upload, share and manage files on Pinata from Claude". That covers three kinds of work, which are uploading files to Pinata, sharing them, and managing them. All three are done from Claude, while the files themselves are on Pinata.